**Q: Our docs team merges skill improvements several times a day. When do agents that are already mid-task start using them?**

They don't, at least not within the session they're in. Claude Managed Agents (beta) scans a mounted GitHub repository's `.claude/skills` directory exactly once, at the moment the session starts. Commits that land afterward aren't picked up, whether they add a brand-new skill or reword an existing `SKILL.md`.

So a skill merged at noon isn't loaded by a session that began at nine. To give the agent the updated set, start a new session that mounts the repository; its startup scan finds the skills in the state that is checked out for it.